Six questions, taken in a fixed sequence, turn a verified proof into clean LaTeX in Anthropic's math-olympiad skill. A fresh subagent first looks for hindsight shortcuts, then for overkill, and then decides what to cut. It goes on to settle lemma granularity, the order of exposition, and finally the step names. The result is written out using the skill's LaTeX template. This sequence makes up the body of the skill's Presentation Pass Prompt.